# Matching the Claude Code Installer to Your Windows Shell

Windows has two command shells that matter when installing Claude Code: PowerShell and CMD (the Command Prompt). Each has its own install command, and neither command works in the other shell.

The PowerShell command downloads a script with `irm` and passes it to `iex`, which runs it:

```powershell
irm https://claude.ai/install.ps1 | iex
```

The CMD command saves a batch script to `install.cmd`, runs it, and then deletes it:

```batch
curl -fsSL https://claude.ai/install.cmd -o install.cmd && install.cmd && del install.cmd
```

Pasting one of these into the opposite shell produces a recognizable error, and the wording tells you which way the mix-up went.

When the terminal answers `'irm' is not recognized`, you are in CMD and ran the PowerShell line. Two remedies exist. You can search for "PowerShell" in the Start menu, open it, and run the `irm` command there, or you can remain in CMD and run the `curl` command shown above.

The reverse mistake yields `The token '&&' is not a valid statement separator`. Here the window is PowerShell and the pasted text was the CMD installer. Running `irm https://claude.ai/install.ps1 | iex` in that same window resolves it.

Both routes end with the same check. Open a new terminal and ask for the version:

```text
claude --version
```

A working installation prints a version number in a form such as `2.1.211 (Claude Code)`.